**Reading a 400 response when retrieving a Message Batch**

When a call to `GET /v1/messages/batches/{message_batch_id}`, the Claude API's Retrieve a Message Batch endpoint, fails, the cause may be one of the general HTTP errors that every method can return. It may also be one of two coded errors listed for the endpoint. Those two share HTTP status 400, so a client tells them apart by reading `error.details.error_code` in the response body. The values to check for are `organization_on_hold` and `claude_code_key_creator_not_member`.